Once a Privacy Impact Assessment (PIA) has been drafted, someone must decide what happens next, and in Anthropic's `claude-for-legal` repository that choice belongs to the lawyer. Claude lays out the options as a next-steps decision tree and leaves the selection of a branch to counsel. The tree follows `## Outputs` in the CLAUDE.md of the `privacy-legal` plugin. Closing the PIA this way is an instruction in that plugin's `pia-generation` skill.